**Porting our Claude Managed Agents setup from Python to Java, with a C# service next. Do names like `allowed_domains` carry over?**

The settings carry over, but the spelling changes with the SDK language. In the Claude Managed Agents beta, Java and PHP write these security fields in camelCase, and C# and Go write them in PascalCase:

| Base name | Java, PHP | C#, Go |
| --- | --- | --- |
| `injection_location` | `injectionLocation` | `InjectionLocation` |
| `allowed_domains` | `allowedDomains` | `AllowedDomains` |
| `permission_policy` | `permissionPolicy` | `PermissionPolicy` |
| `default_config.enabled` | `defaultConfig.enabled` | `DefaultConfig.Enabled` |

The one-word fields matter for your C# service: `networking` becomes `Networking` and `budget` becomes `Budget`, and Go capitalizes them the same way. Your Java port therefore uses `allowedDomains` for a web tool's allowlist, and the C# one uses `AllowedDomains`.